Dropping to a cheaper model might offer the largest possible saving in a Claude API project and so lead the list of candidate levers, yet model choice trades away intelligence and is applied last. To stop anyone treating the top row as the first diff, the `/claude-api cost-optimize` workflow labels its shortlist table with the words "ranked by savings ceiling, not application order."